**Q: When did monday.com's agent-first product launch, and how much use has it seen?**

It launched in May 2026. As of an August 20, 2026 claude.com article, monday.com's customers had had more than 5 million interactions with agents on the platform since that launch. The article describes the rebuild as the most significant change in the company's history. monday rebuilt its entire product experience around humans and agents working together, and it used what was already built in: context, workflows, boards, permissions, and governance. The announcement followed months of intense work.